Before launching a self-hosted sandbox worker on a fresh host, confirm that its working directory exists. Claude Managed Agents (beta) requires the directory to be in place prior to worker startup, so the order is directory first, worker second. With the Python SDK, the path to check is whatever you hand to `EnvironmentWorker` through `workdir`, for instance:

```python
workdir="/workspace"
```